Trainual is a plugin listed on the Claude marketplace. It connects Trainual to Claude so that users can search their company's training, operations, and performance data. The listing sums up the plugin in one line: "Search your training, operations, and performance data." What a user can reach through the plugin follows that user's Trainual permissions.